**What's the supported way to get a session's files off a self-hosted Claude Managed Agents server before they're cleaned up?**

There are two routes to the contents of `/workspace`. You can copy the files out of the session's container or pod while it's running, or you can mount the session's volume read-only and copy from the mount. Pausing the agent ends its sessions' sandboxes, so the mount is the route that doesn't depend on a running sandbox.

Whichever you choose, use a tool that doesn't follow symbolic links. `tar` is one such tool. Once the copy finishes, confirm that it printed no error, check that `tar -tf` lists the files you expect, and unpack the archive in an empty folder.